A recipe assistant writes the current time into its system prompt on every turn. After a backup model answers once, the developer expects it to keep the conversation, but the original model runs again on each request.

The behavior she wants is sticky routing, part of server-side fallback on the Claude API (beta, header `server-side-fallback-2026-07-01`). It sends later requests that set `fallbacks` straight to the fallback model that answered, but only on a match. The request has to begin with the same `system`, `tools` and messages, and name the same model. A changing timestamp in `system` breaks that, so the prompt should stay fixed.

Two other limits apply. The routing belongs to a single workspace, so a request from another workspace doesn't use it. It lasts about 1 hour, counted from the most recent request it served, and it is best effort even within that time.